The organization 403 for vaults opens with `The organization that sent this request is not allowed from this sandbox.` In Claude Managed Agents (beta, header `managed-agents-2026-04-01`), the Claude API returns it for vault or vault credential requests from a `limited` cloud sandbox that fail because another organization owns the API key. The key may be perfectly valid. Resolve the error by moving the call out of the sandbox; adding hostnames to `allowed_hosts` has no effect on it.